# Worked Example: From a Multi-Sample Peak Matrix to Clusters with PeakVI

Suppose `adata` holds a filtered, binarized scATAC-seq peak-cell matrix from several samples, each recorded in `adata.obs['sample_id']`. This example applies the settings from `atac_peakvi.md`, the reference on PeakVI dimensionality reduction, batch correction and differential accessibility that belongs to the scvi-tools skill in the Bio-Research plugin of Anthropic's knowledge-work-plugins repository.

Because there are several samples, the sample labels are copied into a batch column, and the data is registered with that column. A single-batch dataset would omit the optional `batch_key`.

```python
adata.obs['batch'] = adata.obs['sample_id']
scvi.model.PEAKVI.setup_anndata(adata, batch_key="batch")
```

Next comes the model, with 20 latent dimensions and two layers each in the encoder and decoder. Training runs for at most 200 epochs with early stopping switched on and a `batch_size` of 128. Plotting the `elbo_train` history checks how training went.

```python
model = scvi.model.PEAKVI(
    adata,
    n_latent=20,
    n_layers_encoder=2,
    n_layers_decoder=2
)
model.train(max_epochs=200, early_stopping=True, batch_size=128)
model.history['elbo_train'].plot()
```

The trained model's latent space is saved in `adata.obsm` under the key `X_PeakVI`. Scanpy computes neighbors on that representation with 15 neighbors, then a UMAP embedding and Leiden clusters at resolution 0.5. The final plot colors cells by cluster and by batch in two columns.

```python
adata.obsm["X_PeakVI"] = model.get_latent_representation()
sc.pp.neighbors(adata, use_rep="X_PeakVI", n_neighbors=15)
sc.tl.umap(adata)
sc.tl.leiden(adata, resolution=0.5)
sc.pl.umap(adata, color=['leiden', 'batch'], ncols=2)
```